A web agency developer moved a client's Zoom-connected booking site to a new address. Users still reach the consent screen, but the step that trades the returned code for a token now fails. The return address in his code looks nearly the same as the one registered for the app.

Nearly the same is not enough, according to the OAuth 5-Minute Preflight Runbook in the partner-built Zoom plugin for Claude. The `redirect_uri` sent in a Zoom OAuth token exchange must exactly match the Marketplace configuration. The runbook names four parts to match: scheme, host, path and trailing slash.

He places the Marketplace value beside the `redirect_uri` in his token request and compares each part, including whether both end in a slash. The runbook lists error 4709 as a redirect mismatch, and its fix is to correct the exact redirect URI.